A 3D-printing service has Claude stream model scripts into a tool, from a Python worker and a TypeScript preview server. Both occasionally die with a parse error that slips past their error handling.

With `eager_input_streaming` on, the Claude SDKs still raise when tool-input JSON cannot be parsed at all, and the location differs by language. Python raises `ValueError` from the stream iterator, so the guard encloses the entire `with` block:

```python
try:
    with client.messages.stream(...) as stream:
        message = stream.get_final_message()
except ValueError:
    ...  # re-issue the request, with a retry cap
```

TypeScript builds the input at `content_block_stop`, and the error rejects whatever is awaited at that moment. That is the `for await (const event of stream)` loop when events are iterated, and otherwise `await stream.finalMessage()`. One `try` must therefore cover the iteration and the final read together.